A preserved-thinking migration adapts a Claude API application so that replayed `thinking` blocks stay valid, which requires that the conversation before each block is unchanged. It treats history edits in two ways. Accidental edits, such as a timestamp nobody needed in the system prompt, are deleted outright. Deliberate edits are swapped for their append-only form, which adds to the conversation without altering what was sent. When a deliberate edit has no append-only form yet, its effect is measured and a decision follows from that measurement.